Diego, an ecologist, wants to follow up on an analysis from his phone at a field site and run a model on his workstation's graphics card. His Enterprise organization is deciding how to offer Claude Science (beta), Claude's scientific research tools, and the choice determines where he can work.

With the **Chat and Cowork unified** setting on, which is the recommended setup, Claude Science is used on web, desktop, and mobile. Code runs in the cloud, on the member's computer, or on a server or cluster.

In Cowork only, Claude Science is used in the Claude desktop app on Mac or Windows. Code runs on the member's computer without its GPU, or on a server or cluster over SSH. Cowork only would leave Diego without phone access and without his local GPU, so he asks an Owner for **Chat and Cowork unified**.